**Q: Typical problems claude-md-improver flags?**

Six common issues are listed in the claude-md-improver skill, which belongs to the CLAUDE.md Management plugin in anthropics/claude-plugins-official and audits the CLAUDE.md files that give Claude Code project context:

1. **Stale commands**: build commands that no longer work
2. **Missing dependencies**: required tools that are not mentioned
3. **Outdated architecture**: file structure that has changed
4. **Missing environment setup**: required env vars or config
5. **Broken test commands**: test scripts that have changed
6. **Undocumented gotchas**: non-obvious patterns that are not captured

Three of them (stale commands, outdated architecture and broken test commands) concern content that no longer matches the codebase. The other three concern information that the file leaves out.